Anthropic's commerce agent blueprint is a package for building commerce agents on Claude, meaning AI agents that help shoppers buy or help merchants run a store. It contains the harnesses, patterns and guardrails that, according to Anthropic, an engineering team needs to get a commerce agent running in days. Anthropic launched it together with live demos for each vertical and an engineering deep-dive on how it was built, and the release was timed for holiday season planning.